**The node where I want to host SPIRE's discovery provider can't reach SPIRE Server, though it has a SPIRE Agent. Am I stuck for Claude API federation?**

You aren't. The SPIRE OIDC Discovery Provider, which publishes the signing keys Anthropic fetches during Workload Identity Federation, accepts two kinds of configuration block.

A `server_api` block connects the provider to SPIRE Server's privileged API socket, so it only works when the provider can reach that socket. A `workload_api` block, which takes `socket_path` and `trust_domain`, obtains the bundle through a SPIRE Agent's Workload API instead.

Your node fits the second case, so configure `workload_api`. It is also the right choice when the Server is reachable but you don't want the discovery provider to have access to the Server API.